**Running a prompt against your own tool in Python**

After `create_sdk_mcp_server` has wrapped a custom tool in an in-process MCP server, a Python application using the Claude Agent SDK still has to attach that server to a request, approve the tool and read the replies. Attachment and approval are both set on one object, `ClaudeAgentOptions`, through `mcp_servers` and `allowed_tools`. Replies arrive by iterating asynchronously over `query`.

```python
options = ClaudeAgentOptions(
    mcp_servers={"converter": converter_server},
    allowed_tools=["mcp__converter__convert_units"],
)

# inside an async function
async for message in query(prompt="What is 72°F in Celsius?", options=options):
    print(message)
```

Both names are imported from `claude_agent_sdk`.